**Questions and answers: paying for thinking and long context on the Claude API**

*Are thinking tokens input or output?*
They are billed as output tokens, a single time, when Claude generates them. They are a subset of the `max_tokens` parameter, they use room in the context window, and they count toward rate limits.

*Can I predict how many thinking tokens a request will use?*
Under adaptive thinking the number varies from one request to the next, because Claude decides its thinking allocation dynamically.

*Will an old thinking block cost me anything in later turns?*
That depends on whether the model keeps previous blocks. On a model that does, such as Claude Opus 4.5 or Claude Haiku 5.5, the block becomes part of the input of later requests and is billed as input tokens along with the rest of the history.

*What happens on Claude Haiku 4.5?*
All Haiku models through Claude Haiku 4.5 strip previous thinking blocks, as do Opus models before Claude Opus 4.5 and Sonnet models before Claude Sonnet 4.6. The API does this automatically when you pass the blocks back, so you don't have to remove them yourself. The blocks are not carried forward as input, which leaves more token capacity for conversation content.

*Does a very long prompt have a special price?*
Standard pricing applies to long-context requests. Claude Haiku 5.5 is the exception: there, prompts over 100,000 tokens cost more.